A contracts manager at a hotel group says the company always insists on certain terms from its AI suppliers. She suspects the signed deals don't all match that claim and wants to find out.

The ai-governance-legal plugin in Anthropic's claude-for-legal repository checks this during setup. Its cold-start-interview skill asks for key vendor AI agreements or AI addenda, meaning the contracts with the main AI vendors, to see what was actually agreed. Claude is told to map four things for each vendor: data use terms, liability positions, auditability commitments, and any AI-specific provisions. It then flags gaps against what the company said it requires, so a signed term that falls short of her stated position is pointed out. The agreements also become the starting playbook for /vendor-ai-review, the skill that reviews vendor AI contracts.